**`session.thread_status_running` and `session.thread_status_idle`**

These two events track individual threads in beta Managed Agents sessions on Amazon Bedrock. `session.thread_status_running` means a session thread has begun executing. `session.thread_status_idle` means a session thread has yielded and is awaiting input. Each is emitted on the thread's own stream, and for child threads each is also cross-posted to the primary stream.